On a first Kubernetes install of self-hosted Claude Managed Agents with sandboxes under the standard `runc` runtime, follow the installation until `cma-values.yaml`, the sandbox values file, is saved. Stop ahead of the last `helm install`, set up `runc`, and then run:

```bash
helm install cma kubernetes/chart --namespace cma -f cma-values.yaml --wait
```

An existing install uses the upgrade form:

```bash
helm upgrade cma kubernetes/chart --namespace cma -f cma-values.yaml --wait
```

Either command starts in the top directory of the archive matching the server's release.